Fearing that old conversations would vanish overnight, the builder of a home-brewing recipe assistant wrote an hourly job that copies every exchange between her agent and its users into her own storage. The assistant runs on Claude Managed Agents, which is in beta.

That fear doesn't match how the product works. A Managed Agents session is a stateful resource, and its transcript persists until you delete it. A brewer's discussion of hop timings from last month is still there unless her code removed it, so the hourly copy is unnecessary as protection against expiry. The reverse also holds: clearing out abandoned sessions is her job.

This persistence goes together with the product's data-retention status. Managed Agents is not eligible for zero data retention (ZDR). The single exception is self-hosted Managed Agents under Legacy ZDR.